A developer on macOS or Linux whose current git branch is a symbolic ref (a ref that names another ref) gets a refusal with an explanation when trying to upload that checkout for review in Claude Code. Symbolic refs in general are omitted from the upload of a local checkout. Both behaviors were introduced in Claude Code 2.1.285, and the command they apply to is `/ultrareview`.